Six tools handle hotels in a Claude marketplace plugin built for travel search and price-drop alerts. Their names are `hotel_details`, `hotel_price_calendar`, `hotel_booking_options`, `search_hotels`, `track_hotel` and `add_hotel_bucket_list`. The plugin that provides them, and that also offers separate tools for flights, seats and tracked alerts, is SlickTrip, which does not take payment for any stay.